A slide deck saved as .pptx or .ppt, or a workbook saved as .xlsx, .xls or .xlsm, is in a format that Anthropic says its AI collaborator can understand. The first pair are PowerPoint presentation files and the other three are Excel spreadsheet files. Anthropic makes this statement about Claude in the list of file types on the Claude product overview page.